Before trusting a teammate's pipeline, a QA engineer named Owen wants to see the exact string that stands in for a Claude tool when tools are compared by meaning. The Claude Cookbook's Python recipe "Tool search with embeddings" includes that check. Its helper `tool_to_text` flattens a tool definition's name, description and parameters into text for embedding, and the recipe tries it on `get_weather`, the first entry of its tool list:

```python
sample_text = tool_to_text(TOOL_LIBRARY[0])
print(sample_text)
```

Three lines come out:

```
Tool: get_weather
Description: Get the current weather in a given location
Parameters: location (string): The city and state, e.g. San Francisco, CA, unit (string): The unit of temperature
```

Owen can use this as his expected value. Each parameter shows its name, type and description, while the schema's `enum` values for `unit` (`celsius`, `fahrenheit`) and its `required` list do not appear in the text.